The permissions are granted and the account-level identity setting is on, says the message from IT to a developer building a lost-and-found matcher for a train station. She wonders what else stands between her and a first reply from Claude.

Besides IAM permissions and outbound web identity federation (the one-time AWS setting IT enabled), calling Claude Platform on AWS requires three things. The first is an active AWS account with a subscription to the service. The second is the AWS CLI, installed and configured. The third is a workspace ID, which has the form `wrkspc_` followed by an alphanumeric identifier. She creates the workspace from the AWS Console after account setup is complete. Its ID then appears under **Workspaces** in the Claude Console and in the **Workspaces** section of the AWS Console service page, and she can place it in `ANTHROPIC_AWS_WORKSPACE_ID` for SDK clients to read.